**If the SDK falls back to another model after a refusal, what do I pay?**

*I added `BetaRefusalFallbackMiddleware` to my Python client. Is the retry free, or charged at the rate of the model I first asked for?*

Neither. Client-side fallback, the beta Claude SDK middleware that resends a refused Messages API request to the next model in your list, makes each retry a separate request billed at the fallback model's prices. If Claude Opus 5.5 refuses and `claude-opus-4-8` answers, that answer is charged at `claude-opus-4-8` rates. In some cases the refused request is billed as well, so don't assume that the first attempt always costs nothing.

The middleware does redeem fallback credit for you, which keeps a cached conversation from being billed as a second cache write.